# Case study: a repository assistant with traffic in both directions

A team wants a Claude Managed Agents session to start on every GitHub push, and wants the author to hear back when the session goes idle. The design has two HTTP receivers, and only one of them is a Managed Agents webhook.

**Inbound from GitHub.** The first receiver accepts GitHub's push notification and calls `sessions.create()`. Nothing about that request is defined by Anthropic. It is ordinary application code, with no Anthropic-specific wire format. Managed Agents webhooks run the other way, from Anthropic to you, and report session and vault state.

**Inbound from Anthropic.** For the second half, the team has three options: hold an SSE (server-sent events) stream, poll, or let Anthropic POST to an HTTPS endpoint when the resource changes state. The team already runs an HTTPS server and prefers not to keep a stream open or run a polling loop, so it chooses the webhook and subscribes to `session.status_idled`.

**What arrives.** The payload is thin, holding the event type and resource IDs and nothing more. It says which session went idle but does not contain the session. After verifying the delivery with `client.beta.webhooks.unwrap()` in the Python SDK, the handler fetches the current state:

```python
data = event.data
match data.type:
    case "session.status_idled":
        session = client.beta.sessions.retrieve(data.session_id)
        notify_user(session)
```

Here `event` is the value that `unwrap()` returned, and `notify_user` is the team's own function for messaging the author.

**Result.** The GitHub route starts the work, and the Managed Agents route reports on it. The webhook removes the need to watch the session, while one `client.beta.sessions.retrieve()` call per event remains part of the handler.